**Push-only and webhook-only hosts for MCP Events**

Of the three delivery modes in the Model Context Protocol (MCP) Events extension (`io.modelcontextprotocol/events`), namely poll, push and webhook, some host applications implement a single one. Push is the only mode for OpenCode and for Docker Agent. Webhook is the only mode for Hermes Agent and for OpenClaw. These entries come from the community-maintained Extension Support Matrix, which warns that most of its Events implementations were made before SEP-3415 became Final and follow the draft.